**Building a dashboard of Claude Managed Agents sessions. How do I wire up a "Previous" button?**

Use the `prev_page` cursor. Backward pagination was added to session listing on June 30, 2026, when `GET /v1/sessions` began returning `prev_page` alongside the `next_page` cursor. A cursor is a value from the response that points to another page of results. To go back, take the `prev_page` value from the page the user is viewing and send it as the `page` parameter:

```
GET /v1/sessions?page={prev_page}
```

Here `{prev_page}` stands for the cursor value that the response returned. The parameter is named `page`; `prev_page` is the name of the cursor you read from the response.